A sports-stats service calls Claude through Amazon Bedrock. After upgrading to the `anthropic` Python SDK 1.x, its container crashes at startup with `ValueError`, and its streaming usage dashboard goes blank once the crash is fixed.

On 0.x, `AnthropicBedrock()` and `AsyncAnthropicBedrock()` warned and fell back to `us-east-1` when no region was configured. On 1.x they raise `ValueError` at construction. The region resolves from `aws_region=` first, then `AWS_REGION` / `AWS_DEFAULT_REGION`, then the boto3 session or `aws_profile`. The team supplies its real region, hardcoding the old default only after confirming that it was the one in use:

```python
client = AnthropicBedrock(aws_region="us-east-1")
```

The dashboard consumed the `amazon-bedrock-invocationMetrics` stream frame. SDK 1.x skips event types it does not know, and this frame is the only known case. Code that filtered it out can be deleted. Users who consumed it are asked to open an SDK issue.